**Our retry queue for failed Claude OAuth revocations can back up over a weekend. After a 503, is there a deadline, or is a late retry as good as a prompt one?**

It depends on the identifier. After a `503` from the revocation endpoint of Claude Platform OAuth (beta), a request made with `connection_id` can be retried whenever you like. One made with `user_profile_id` should be retried within a day.

Past that day, a `user_profile_id` retry still ends connections that are active. However, it no longer revokes the leftovers of connections the failed request had already ended, such as their OAuth tokens. To clear those, send each stored `connection_id` in its own request. The connection ID is returned by the `authorization_code` grant and not by a refresh, so save it at the code exchange.